Noor is prototyping a Java assistant that writes field notes for a birdwatching club. She builds with Gradle and wants a minimal build script that pulls in a Claude client and launches her program.

The Claude API Java quickstart supplies one for the Anthropic Java SDK, saved as `build.gradle.kts`:

```kotlin
plugins {
    application
}

repositories {
    mavenCentral()
}

java {
    toolchain {
        languageVersion = JavaLanguageVersion.of(25)
    }
}

dependencies {
    implementation("com.anthropic:anthropic-java:3.27.0")
}

application {
    mainClass = "QuickStart"
}
```

It applies the `application` plugin and names `mavenCentral()` as the repository, since the SDK is published on Maven Central, where the current version is listed. The toolchain is Java 25, in line with the need for JDK 25 or later. The `implementation` line adds SDK version 3.27.0, and `mainClass` matches her `QuickStart.java`. Noor starts the program with `gradle run`.